**List Review Cases and Get Review Case**

List Review Cases is a beta endpoint of the Claude API that lists the review cases of every organization that the API key can reach. Results come newest first by default. Unless `status` is set, both open and closed cases are returned. Its companion, Get Review Case, reads one case, identified by `{case_id}` in the path.

```text
List Review Cases  GET /v1/compliance/review/cases
Get Review Case    GET /v1/compliance/review/cases/{case_id}
```